Six topic groups shape the questions for a management presentation during due diligence. The session warms up with Business Overview, moves through Revenue & Growth, Competitive Positioning and Operations & Team, and reaches Financial Deep-Dive and Forward Look last. That layout applies to management presentations specifically, since the structure depends on meeting type, with questions arranged by both priority and topic. It comes from dd-meeting-prep, a skill in the private-equity plugin of Anthropic's anthropics/financial-services repository.